**I've been using chatbots for a couple of years and mostly want a list of clever prompts that get better answers faster. Will AI Fluency for students give me that?**

That isn't its focus. AI Fluency for students, a Claude Academy course, sets shortcuts and prompt tricks aside in favor of lasting skills, which it develops through the 4D Framework: Delegation, Description, Discernment, and Diligence. The aim is for students to collaborate with AI effectively, efficiently, ethically, and safely, in both learning and career contexts. The course draws a line between using AI, which you have already been doing, and being fluent with it, and it teaches the second.